**I'm new to the Claude API's organization analytics. When a row shows some usage, how does the API describe what sort of identity it belongs to, say a person versus a service account?**

The beta organization Analytics API has a type for that, `BetaAnalyticsActorType`. It gives the kind of identity that a row's usage is attributed to, and it takes exactly one of four string values:

- `"api_actor"`
- `"federated_actor"`
- `"service_account_actor"`
- `"user_actor"`

The distinction you describe is the one between `"user_actor"` and `"service_account_actor"`, but those are only half the list. Logic that branches on the actor type also has to handle `"api_actor"` and `"federated_actor"`.